# Decision guide: where Claude Desktop's SSH keys belong

Two Claude Desktop keys need a place chosen with care: `sshConfigs`, which puts named SSH connections in each user's environment picker, and `disableDesktopLocalSessions`, which turns off Code sessions on the device when it is `true`. The right place depends on how devices receive their configuration.

**Device management.** Both keys sit alongside the other Claude Desktop settings delivered to devices. The Linux configuration file takes `sshConfigs` as a JSON array. A `.mobileconfig` or a registry policy takes the same array written as a JSON string.

**A bootstrap server or the Enterprise Admin Console.** Set `disableDesktopLocalSessions` in the server's response or in the console. That configuration replaces the value from device management, and it does so even where it leaves the key out. A `true` delivered only through device management is therefore not enough on these devices. In a bootstrap response, `sshConfigs` goes inside the `codeSurface` object, and it is one of the keys that require user consent.

**Applied locally by users.** Use Claude Code's managed settings for both. Add `sshConfigs` there, and add Claude Code's own key named `disableDesktopLocalSessions`. Avoid putting `sshConfigs` in Claude Desktop's own profile, registry policy or Linux file on these devices, because the app then stops reading the configuration that users applied. This route carries its own risk: new Claude Code managed settings can replace Claude Desktop's policy, including the sandbox.

| Delivery | `sshConfigs` | `disableDesktopLocalSessions` |
|---|---|---|
| Device management | Claude Desktop configuration | Claude Desktop configuration |
| Bootstrap server | Inside `codeSurface` in the response | In the response |
| Applied locally | Claude Code managed settings | Claude Code managed settings |